"The Claude Cowork product guide" includes an explanation of how to use plugins for specific kinds of knowledge work. Anthropic gives marketing and product management as examples of such work. The guide, dated June 5, 2026, is a practical introduction to Claude Cowork, Anthropic's knowledge work agent that runs in the Claude desktop app, and plugins are one of its topics alongside workflows and habits.